Tomás builds a mobile game. A team of agents is coordinating in one terminal, and he wants a separate Claude Code session in another terminal to pick up the team's structured coordination messages too.

Cross-session messaging, which lets Claude deliver a message from one Claude Code session to another, won't carry those. Claude sends only plain text across sessions, and structured agent team protocol messages stay within their team. A message also never includes the sender's conversation history or files; to move a whole conversation, Tomás would resume the session instead.

What works is asking Claude to put the outcome into words:

```text
Tell the session in my other terminal what the team decided about the save format
```

Claude finds the target with `ListAgents` and sends with `SendMessage`. The feature requires Claude Code v2.1.224 or later on macOS, Linux and WSL 2, or v2.1.234 or later on native Windows.